A newly hired clinical instructor worries that software will either do her students' thinking for them or be too hands-off to help. She wants to control how much work lands on each side and doesn't know where to begin.

The `/legal-clinic:build-guide` skill in the legal-clinic plugin (anthropics/claude-for-legal repository) puts that question to the supervising attorney: "How much should the skills do vs. how much should the student do?" The answer is a pedagogy posture, a setting with three values: guide, assist or teach.

Guide is the default. Under it, the skill produces structure, students fill in the substance, and the skill gives feedback. The skill describes this posture as balanced and says most clinics start there. In her practice-area guide, the choice is recorded like this:

```
pedagogy_posture_default: guide
```

She can re-run the command later to revise the setting.